Two failures puzzle the developer of a furniture-assembly helper that gives Claude Sonnet 5.5 and Claude Opus 5.5 separate fixed prompts. Chats that begin on Sonnet fail as soon as Opus takes over, while chats that begin on Opus survive the move to Sonnet and fail on the way back.

This matches behavior observed on 2026-12-16 on the Claude API, with each model given its own fixed prompt or tool set and `prefix_mismatch_behavior` in `"error"` mode. Sonnet 5.5 to Opus 5.5 returned a 400 at the switch. Opus 5.5 to Sonnet 5.5 and back returned a 400 at the return. Both times the failing thinking block was Sonnet 5.5's, caught by the prefix check, which requires the earlier conversation to be unchanged. In `"drop_block"` mode only the other model's blocks are dropped.

The fix is to send both models the same `system` and `tools`.